Screens of installation text fill the top of an analyst's Jupyter notebook, pushing her actual lesson far down the page. The cookbook-audit style guide in the anthropics/claude-cookbooks repository has a fix. When installing with pip, it says to use `%%capture` so that the install output is not printed to the Jupyter stdout, since that output can be very noisy. Its good example also installs all of the packages in a single line:

```python
%%capture
%pip install -U anthropic scikit-learn voyageai
```

The guide's bad example has no `%%capture` and gives each package its own line:

```python
%pip install anthropic
%pip install foo
%pip install bar
```

The analyst merges her separate install commands into one `%pip install` line and puts `%%capture` above it.